**Q: I'm new to Claude Code and I see a `.claude` folder in my repo and another one in my home folder. Are they the same thing?**

They are separate directories with different reach. The `.claude/` directory inside a project configures Claude Code for that one project. If you use git, commit most of its files so your teammates get the same setup, and leave personal files such as `settings.local.json` out.

The home-directory copy, `~/.claude`, applies to every project you open on that machine. On Windows its path is `%USERPROFILE%\.claude`. A handy way to decide: put something in the project's `.claude/` when it belongs to that codebase, and in `~/.claude` when you want it across all your work on that computer.